The Activity Feed of the Compliance API and Google's Cloud Audit Logs each supply part of the audit trail for Claude Models on Google Cloud (Anthropic managed), the Claude API run by Anthropic and reached through a Google Cloud project. Cloud Audit Logs lives in that project and sees only requests that pass through `claude.googleapis.com`. The Activity Feed records changes made in the Claude Console, once the Compliance API has been turned on. Opening the Claude Console shows up in Cloud Audit Logs, under the Admin Activity logs, but what happens afterward can be missing there.